An elevator maintenance firm's developer is eager to write a prompt that dispatches building managers' requests. Two veteran dispatchers do this today using rules that nobody has written down.

The first step in building a ticket routing workflow with the Claude API is to understand the existing ticketing system before automating. The more the developer knows about how humans handle certain cases, the better the developer can work with Claude on the task. Questions worth putting to the dispatchers include:

* Which criteria decide the SLA (service level agreement) or service offering applied?
* Does routing pick the support tier or the product specialist that receives a ticket?
* Which automated rules or workflows already exist, and in what cases do they fail?
* How are edge cases or ambiguous tickets handled?
* How does the team prioritize tickets?